**Q: The pool is only for Claude Tag anyway, so isn't it simplest to grant roles to the whole pool with the `/*` wildcard?**

Leave the pool-wide principal set empty of grants. When you give Google Cloud IAM roles to Claude Tag's federated identity, grant nothing to `principalSet://…/workloadIdentityPools/claude/*`, and limit what you do grant to what Claude needs.

Two narrower members are available. A `principal://` member ending in one agent's full subject covers a single agent, which is Claude's identity in one Slack channel. To cover all of your organization's agents, map `attribute.org` from `assertion.tenant` on the workload identity provider and grant to the principal set ending in `attribute.org/<your organization ID>`.